**Questions and answers on agents and sessions in Claude Managed Agents**

These answers cover the beta of Claude Managed Agents, in which an agent is a reusable configuration and a session starts by referencing it.

*Can one session use different settings from its agent?*
Yes. A session may override `model`, `system`, `tools`, `mcp_servers` and `skills`. The agent itself is left unchanged.

*What do the three capability fields among those hold?*
`tools` brings together pre-built agent tools, MCP tools and custom tools. `mcp_servers` names MCP servers, which offer standardized third-party capabilities. `skills` contributes domain-specific context through progressive disclosure.

*Are the field names the same in every SDK?*
No. In Go the MCP field is `MCPServers`, in C# it is `McpServers`, and in Java and PHP it is `mcpServers`. Ruby uses `system_` for the system prompt. C# and Go spell the other fields `Name`, `Model`, `System`, `Tools`, `Skills`, `Multiagent`, `Description` and `Metadata`.

*Which models can power an agent?*
Twenty are supported: `claude-fable-5-2`, `claude-mythos-5-2`, `claude-fable-5-1`, `claude-mythos-5-1`, `claude-fable-5`, `claude-mythos-5`, `claude-mythos-preview`, `claude-opus-5-6`, `claude-opus-5-5`, `claude-opus-5`, `claude-sonnet-5-6`, `claude-sonnet-5-5`, `claude-sonnet-5`, `claude-haiku-5-5`, `claude-haiku-4-5-20251001`, `claude-opus-4-8`, `claude-opus-4-7`, `claude-opus-4-6`, `claude-sonnet-4-6` and `claude-opus-4-5-20251101`.

*How long does a session transcript last?*
It persists until you delete it, since sessions are stateful resources.

*Is the feature covered by Zero Data Retention (ZDR)?*
It is not eligible for ZDR, apart from self-hosted Managed Agents under Legacy ZDR.